# Observing the Long-Horizon Coding Agent

Anthropic's `riv2025-long-horizon-coding-agent-demo` repository, built for the AWS re:Invent 2025 demo and now archived, builds full-stack applications from GitHub issues using AWS Bedrock AgentCore and the Claude Agent SDK. Its LEARNINGS.md file, written after the project was deployed to a new AWS account, lists six signals for watching a session and what each one depends on.

Two signals come from CloudWatch. Logs worked only after two separate fixes: the IAM policy needed `logs:*`, and the log group named in the OTEL (OpenTelemetry) configuration needed a `-DEFAULT` suffix, because AgentCore creates the group under this name:

```
/aws/bedrock-agentcore/runtimes/<RUNTIME_ID>-DEFAULT
```

Here `<RUNTIME_ID>` stands for the AgentCore runtime ID. The second CloudWatch signal is the heartbeat metric, which depends on `cloudwatch:PutMetricData` in the CDK policy.

Two more signals are stored in other AWS services. Screenshots appear in S3 when the agent generates a frontend, and they require the `SCREENSHOT_CDN_DOMAIN` environment variable. The SSM parameters `/claude-code/session-id` and `/claude-code/current-issue` began working after the `ssm:PutParameter` permission was added.

The last two signals are visible on GitHub. The script `bedrock_entrypoint.py` comments on the issue when a session starts and again when it completes. Commits reach the `agent-runtime` branch by two routes, a post-commit hook and a periodic push loop.

The conditions therefore differ by signal: the CloudWatch and SSM signals hinge on permissions (plus the log group name), screenshots hinge on an environment variable and on the agent producing a frontend, and LEARNINGS.md marks the two GitHub signals as working without a listed fix.